A parks department needs a quarterly usage report that looks the same every time, plus occasional one-off studies of trails or playgrounds. Its developer assumes this requires two unrelated outlines for Claude.

Anthropic's example report templates for Agent Skills (instructions Claude loads from `SKILL.md` when relevant) show that one skeleton serves both. The strict version, introduced by "ALWAYS use this exact template structure", fixes the content:

```markdown
# [Analysis Title]

## Executive summary
[One-paragraph overview of key findings]

## Key findings
- Finding 1 with supporting data
- Finding 2 with supporting data
- Finding 3 with supporting data

## Recommendations
1. Specific actionable recommendation
2. Specific actionable recommendation
```

The flexible version keeps those headings and loosens the placeholders:

```markdown
# [Analysis Title]

## Executive summary
[Overview]

## Key findings
[Adapt sections based on what you discover]

## Recommendations
[Tailor to the specific context]
```

After that template comes the line "Adjust sections as needed for the specific analysis type." The quarterly report suits the strict form, and the one-off studies suit the flexible form.